**Client-side rasterization for PDF coordinates**

Client-side rasterization means rendering each PDF page to an image in your own code and sending that image to the Claude API. It is the way to get usable coordinates for PDF content. When the PDF itself is sent, its pages are rasterized server-side at sizes you don't control, so a returned position can't be reliably mapped back to the page. A page image that you rendered has known dimensions and follows the ordinary image rules: no resize within the model's limits, and a computable downscale beyond them.